When an eval runner resends a request while testing a Claude-powered app, the extra attempt should leave a trace in a count rather than vanish, and the waits between attempts should back off with some randomness added. A developer confirms this behavior ahead of any iterative tuning against the eval. The two properties to look for are counted retries and backoff with jitter.